**Does every Claude Code user need `formulae.brew.sh` allowed through the firewall?**

No, only the ones who installed Claude Code with Homebrew. On a Homebrew install, Claude Code contacts `formulae.brew.sh` for update version checks. Other install methods, such as the native installer, npm, or bun, don't contact this host at all.

The firewall rule therefore follows your install method. If some of your developers use Homebrew, add `formulae.brew.sh` to the proxy configuration and firewall rules that cover their machines. If nobody in the organization installs Claude Code through Homebrew, leave the entry out of your allowlist, since Claude Code has no use for it in that setup.